During reporting season, a research associate follows a dozen companies whose management calls cluster into the same week. After each call she reads what executives said, adjusts her forecasts to the new outlook and writes up a note for clients.

Anthropic built its equity research plugin for Cowork around that cycle. According to Anthropic, the plugin accelerates research workflows in three ways: parsing earnings transcripts, updating financial models with new guidance, and drafting research notes. Those steps line up with her reading, her forecast changes and her write-up. Equity research is one of four function-specific plugins that Anthropic introduced alongside a general financial analysis plugin. She can find it in Anthropic's public finance plugin repository and either install it directly or customize it for her firm's workflows, terminology and needs.